A market-research agent starts without internet access. When a user asks for recent news, the backend adds web search to the tool list and resends the whole conversation. Some of these requests come back with a 400 error.

This can happen in the Claude API on models with preserved thinking. On those models, editing the tools, the system prompt or an earlier message invalidates the thinking blocks (the model's reasoning content in the conversation) that come after the edit. Adding the web search tool is such an edit, and so is modifying a tool definition. A request that sends those invalidated blocks back can get a 400 error.

The way to avoid the error is to change tools or instructions by appending a message, leaving earlier content unedited. These edits affect prompt caching too: toggling web search invalidates the system and messages caches, and modifying a tool definition invalidates the entire cache.